A network-administration tutor written in Python calls Claude Opus 5.5 in a dozen places. The developer wants declined questions answered by a second model without editing every call, and wants logs of who answered.

Client-side fallback in the Python SDK is set up once, on the client. `BetaRefusalFallbackMiddleware` retries a refused request on the models you list.

```python
from anthropic import Anthropic, BetaRefusalFallbackMiddleware

client = Anthropic(
    middleware=[
        BetaRefusalFallbackMiddleware([{"model": "claude-opus-4-8", "speed": None}]),
    ],
)

response = client.beta.messages.create(
    model="claude-opus-5-5",
    max_tokens=1024,
    speed="fast",
    messages=[{"role": "user", "content": "How do I close unused ports on a router?"}],
)
print("Served by", response.model)
```

The first attempt uses fast mode on Claude Opus 5.5. If it is refused, the request goes to Claude Opus 4.8 at standard speed, because `None` removes `speed` from the retry. `response.model` names the model that served the reply, which is the value to log.